**Where ready-made add-ons come from**

Tunde, a data engineer, hears a colleague describe a bundle of Claude Code extras that she uses daily. He asks where such bundles are found, and whether he can use the folder that she offers to send him.

The bundle is a Claude Code plugin, a directory of components such as skills and hooks that installs as one unit. Tunde has three ways to get one. The most common is a marketplace: a catalog that lists plugins and records where to fetch each of them. The second is the folder his colleague mentioned, since Claude Code can load a plugin from a folder that another person hands over. The third is to build a plugin himself. Most plugins arrive through a marketplace, but her folder doesn't have to be listed in one for Tunde to load it.